SESSION_START_FAILED, SESSION_JOIN_FAILED and NETWORK_ERROR are three Zoom Cobrowse SDK error names recorded by the zoom-cobrowse-sdk skill, part of the partner-built Zoom plugin in anthropics/knowledge-work-plugins. The skill gives SESSION_START_FAILED the code 1001, SESSION_JOIN_FAILED the code 1011 and NETWORK_ERROR the code 1016. All three sit in the skill's list of session errors, the network error included.